Upgrading a tuned application from Claude Sonnet 5 to Claude Sonnet 5.5 reopens one decision: how many tokens the model should spend. A level that worked before no longer produces the same amount of thinking, since the newer model calibrates its five levels in a different way. The remedy is a new sweep across levels on your own evals. For workloads that are neither agentic nor latency-sensitive, begin with `high`, the Claude API default. The parameter being retested is effort, which Messages API requests set in `output_config.effort`.